Carrying a model's reasoning from one call to the next is possible in three setups of a self-hosted Claude Managed Agents server: the `anthropic` provider, the `bedrock` provider, and a `gateway` with `format: anthropic-messages`. There, the server can send earlier thinking back by using the `thinking.block_binding` field and the `thinking-binding-controls-2026-08-01` beta. In other setups, or with the feature off, a model that omits thinking text by default drops its earlier reasoning without raising an error. The controlling setting is `inference.thinking_binding` (`CMA_INFERENCE__THINKING_BINDING`).